**"Runtime behaviour is the contract" in anthropic-sdk-python**

"Runtime behaviour is the contract" is the rule that the Anthropic Python SDK's CLAUDE.md uses to decide what counts as a breaking change. Under it, a change that only a type checker notices isn't breaking. A subtle change in what the code does at runtime is breaking, and that holds even when every signature stays the same.